# A mentoring conversation: Skills, MCP servers and changing tools on Claude Platform

**Junior:** Our Claude agent should format release notes in our house style. Is that a tool?

**Senior:** It sounds like an Agent Skill, which is a reusable package of instructions, metadata and optional scripts. Claude uses a Skill automatically when it is relevant to the task. You would write a Custom Skill and upload it to our workspace. Anthropic also offers pre-built Agent Skills, for PowerPoint, Excel, Word and PDF files.

**Junior:** The agent also needs the tools on a vendor's remote MCP server. Do I write a client?

**Senior:** The MCP connector makes that unnecessary. It connects Claude to remote MCP servers so it can call their tools. You might run your own client for local servers, prompts or resources, and in that case the SDK's client-side MCP helpers convert between MCP types and Claude API types.

**Junior:** Our ticket server sits inside the private network.

**Senior:** MCP tunnels are built for that. Claude reaches the server over an outbound-only connection, and no inbound ports are opened.

**Junior:** One more thing. I want a publishing tool to become available only after the draft is approved. I planned to append it to the tools array at that point.

**Senior:** Use mid-conversation tool changes. You can offer a tool partway through, or withdraw one, while the tools array stays as it was. The cached prefix, meaning the opening part of the prompt that prompt caching reuses, then stays valid.